**Fetching a page when the user gives a name but no link**

*Our users are chatty and lazy about links. They type things like "check the pricing page for that product" or "read that library's README." I enabled web fetch on the Claude API. Can Claude still get those pages?*

Yes, provided the web search tool is enabled in the same request. Web fetch retrieves content from a specific URL, so Claude needs a way to find the address first. When a user names a particular resource without a link, such as a certain article, a README, a pricing page or a documentation section, a model like `claude-opus-5-6` can use web search to locate the page and then fetch it. For your users, enable both tools together.